A game developer's compile step on Linux reports success inside the sandbox, yet the new output is nowhere in the build folder afterwards. His settings contain `"denyRead": ["**/build/**"]`.

Anthropic Sandbox Runtime (srt) hides such a directory by placing one tmpfs mount, a temporary file system, over it. This applies to a directory listed literally in `denyRead` and to one matched by a `denyRead` pattern ending in `/**` that holds at least one entry when the command is wrapped. Inside the sandbox it is an empty writable directory. His compiler still wrote into `build/`, but into the tmpfs, and the output was lost when the command exited. A file added to the directory on the host afterwards is hidden too.

A matched directory that is empty at wrap time gets no mount. A matched symlink to a directory always gets one, placed on the directory it leads to.